Four default thresholds decide when a vendor bill is flagged if the business owner has no tolerance policy: a total that varies by more than 1% of the purchase order's value, freight and fuel surcharges above USD 50 that the purchase order does not list, a quantity overage of any size, and a price difference above the larger of 2% or USD 25 per line. They are fallbacks, since Claude is to ask the owner a single time and remember the reply. These numbers belong to ap-processor, a skill in Anthropic's small-business plugin.